**What screen reader mode looks like in Claude Code**

Screen reader mode in Claude Code changes how the terminal presents output: it appears as plain labeled lines. The mode is opt-in and was built for screen reader users, rendering the interface as plain text so that a terminal layout does not get in their way. One way to see this output is to set the environment variable `CLAUDE_AX_SCREEN_READER=1`.